Specialized Access in Anthropic's Cyber Verification Program (CVP) requires an organization to attest to eight security controls. Six are shared with Red Team Access: phishing-resistant multi-factor authentication (MFA), API keys replaced at least every seven days, company-domain accounts, organization-controlled devices, outbound network controls, and background checks. The two additions are single sign-on and managed devices with malware protection.